**Are todos delivered as TaskNotificationMessage?**

*I'm listening for `TaskNotificationMessage` in the Python Agent SDK to catch todo updates, since it has "Task" in the name, but nothing about todos ever comes through.*

The name points you to the wrong message. `TaskNotificationMessage` in Python, like `SDKTaskNotificationMessage` in TypeScript, belongs to the task system messages, which report on background tasks, for example commands sent to the background and subagents. Todo activity in the Claude Agent SDK travels elsewhere: it shows up as `tool_use` blocks, such as `TaskCreate` and `TaskUpdate`, inside assistant messages. Inspect the content of assistant messages to see it. The session must also have the task-tracking tools, which models other than Claude Opus 4.7, Claude Sonnet 4.6, Claude Haiku 4.5 and earlier ones get only by opting in.